**An odd error, silence, or a request handled under old rules**

An MCP (Model Context Protocol) client may get back an error whose form depends on the server's implementation, get no reply at all, or see a method that is ambiguous between protocol eras run under older semantics. All three are possible results when a client that speaks only revision `2026-07-28` or later, sending metadata on each request, reaches a server built on the `initialize` handshake of `2025-11-25` or earlier. The specification names this pairing a modern client with a legacy server and lists it as failing.